**"Respond to a compromised tunnel": when a CA triggers it**

"Respond to a compromised tunnel" is the procedure to follow for a Claude Enterprise MCP tunnel when a certificate authority (CA) under **Certificates** can't be explained by anyone. An Owner's having revoked that CA doesn't remove the need. A single entry for a CA that an install lost is considered explained, except when its key could be exposed. Research preview tunnels need release 3.0.0 or later.